**Why is `fallback_credit_token` null since I enabled resumption?**

*My refusal handler used to find a credit token in `stop_details`. I turned on `resumption` for Resumable Messages, and now the field is `null`. Did I lose the beta?*

That result is expected. On the Claude Messages API, fallback credit tokens (beta, `fallback-credit-2026-07-01`) and Resumable Messages can't be combined. When a request enables `resumption`, its refusals carry `null` for `fallback_credit_token` and also for `fallback_has_prefill_claim`. The restriction covers sending too: a request with `resumption` turned on can't include `fallback_credit_token`.

The discount for retrying on another model is still within reach. For requests that use Resumable Messages, do the retry on another model through that feature, because the resumption token gives the same credit.